**Do the Denodo MCP Connector's tools cover schema lookup and VQL validation as well as running queries? I want to confirm before wiring it up.**

They do, judging by the tool names. The Denodo MCP Connector, which connects Claude Desktop to a Denodo Virtual DataPort database through a Denodo MCP Server, lists five tools with fixed names and one naming pattern:

```
get_database_schema
get_view_names
get_view_schema
run_vql_query
validate_vql_query
<database_name>_query_<tagged_view_name>
```

The three get_ tools are named for the database schema, view names and a view's schema, while run_vql_query and validate_vql_query are named for running and validating VQL queries. The last entry is a pattern rather than a single tool name: tools named this way combine a database name, _query_ and the name of a tagged view.